**`high` effort as the starting point for long Claude Fable 5.1 outputs**

`high` is the recommended starting effort level for Claude Fable 5.1, and running at it is the simplest way to handle requests for long deliverables. At `xhigh` and `max`, the model might draft much of the output in its thinking and then write it again, adding delay and output tokens. Step up to either of those levels only for cases where a measurement has shown better quality.